Accessibility issues, UX problems and responsive design gaps are what Anthropic's claude-code-setup plugin wants caught in frontend projects, and it offers a subagent template (a specialized Claude instance running in parallel) for that review. A detected React, Vue or Angular framework prompts the recommendation, as does a `components/` directory or a UI that users see, as opposed to an API-only project. Read, Grep and Glob are its tools and sonnet is its model. Within the plugin's claude-automation-recommender skill, this template goes by ui-reviewer.